Turning a Zoom user's approval into an access token requires the authorization code, which reaches the app as the `code` query parameter, next to `state`, when Zoom redirects to the callback URL. The app sends that code by POST to `https://zoom.us/oauth/token`, authenticating with Basic auth built from base64 of `clientId:clientSecret` and using form-urlencoded content. The body reads:

```
grant_type=authorization_code&code={authCode}&redirect_uri={redirectUri}
```

In the Authentication Guide of the Zoom plugin for Claude, these are the "Handle Callback" and "Exchange Code for Token" steps of User OAuth 2.0.